**Q: Why would a law school clinic need a dedicated onboarding tool? Can't students just read the handbook?**

The ramp skill in Anthropic's legal-clinic plugin (repository anthropics/claude-for-legal) gives turnover as its rationale. It says that every semester a clinic "loses its entire workforce and rebuilds from scratch." Incoming students have to learn procedures, case management, filing conventions and practice-area basics before they are useful. According to the skill, the traditional route takes weeks of reading PDFs, with students asking the professor the same questions every semester. The ramp skill offers a guided walkthrough of that material. It reads the handbook, filing guides and local rules the professor uploaded at setup, teaches them interactively, and adds practice exercises before real cases.